**Decision guide: stdio or streamable HTTP for an MCP server**

A transport is the channel over which an MCP server and its clients communicate. The best practices reference in the mcp-builder skill, part of Anthropic's anthropics/skills GitHub repository, recommends two transports and advises against a third.

**Will the server run remotely or serve several clients?** Choose streamable HTTP. The reference names it as best for remote servers, web services and multi-client scenarios. It provides bidirectional communication over HTTP, supports multiple simultaneous clients, can be deployed as a web service, and enables server-to-client notifications. Deploying as a cloud service and integrating with web applications are both listed as cases for it.

**Will the server run locally for one user?** Choose stdio, which communicates over the standard input and output streams. It is best for local integrations and command-line tools, and it also fits local development environments, desktop application integration and single-user, single-session scenarios. Setup is simple: no network configuration is needed, and the server runs as a subprocess of the client. One warning comes with this choice. A stdio server should not log to stdout and should send its logging to stderr.

**Is SSE an option?** The reference says to avoid it, because SSE is deprecated in favor of streamable HTTP.

The reference compares the two recommended transports on four criteria:

| Criterion | stdio | Streamable HTTP |
|---|---|---|
| Deployment | Local | Remote |
| Clients | Single | Multiple |
| Complexity | Low | Medium |
| Real-time | No | Yes |